**`CLAUDE_CODE_DISABLE_1M_CONTEXT` on Microsoft Foundry**

`CLAUDE_CODE_DISABLE_1M_CONTEXT=1` keeps Claude Code at a 200K context window instead of the 1M token window on Microsoft Foundry. It is relevant because Fable models, Sonnet 5 and later, Haiku 5.5, and Opus 4.7 and later run with 1M tokens of context by default on Foundry. Set the value to `1` when you want the smaller window in place of that default.